**Reducing prompt injection from malicious webpages**

Malicious web content can hold embedded instructions meant to steer an agent, an attack known as prompt injection. Claude Code lowers this risk for searches by keeping raw search content from going straight into the context and placing a summary of the results there instead. The feature reduces the risk rather than removing it. Among Claude Code's built-in security features, this one is called web search summarization.